**If an NDA differs from our playbook, or just says nothing on one of our positions, how does the example /nda-first-review skill for Claude report that?**

The skill, a saved review workflow shown in the Claude for legal tutorial, treats the two cases separately. For a deviation, where a clause departs from the playbook position, it gives the fallback wording and one plain-English line for the deal team. For a gap, where no clause addresses the position, it writes "no clause found" and names the sections it read. When you check the review, search the draft yourself wherever you see "no clause found."